`not read: symlink is broken or leaves the project` is a notice that Claude Code shows after an `@` mention of a symlink, or symbolic link. One message covers two causes, and each has its own fix. If the symlink is broken, repair it. Otherwise, ask Claude to read the file that the symlink points to.